**Where meeting lifecycle requests go in the Zoom plugin**

When a user wants to manage the lifecycle of a Zoom meeting, such as setting one up, changing it or removing it, the current Zoom MCP tools lack a deterministic way to do it. The Zoom plugin for Claude, found under `partner-built` in the `anthropics/knowledge-work-plugins` GitHub repository, handles this by handing the request from one skill to another. Its `zoom-mcp` skill directs Claude to the plugin's REST API skill, whose file is `rest-api/SKILL.md` and whose other name in the instructions is `zoom-rest-api`.